# Reconciliation memo: why our report labels differ from the Security posture page

Our weekly report prints each control's `rating` from the Compliance API Security posture endpoint. Three entries raised questions when compared with the Security posture page, and none is a bug.

**1. The page says Passed, the report says `failed`.** This control is automatic, its check fails, and a Completed attestation is in effect. The page honors the attestation. The API returns `status` `failed`, even where the check alone would give `review`, with `rating` `failed` and `attestation` `null`.

**2. The page says Descriptive, the report says `not_attested`.** The status is `attestation_not_enabled`, a manual control that nobody can attest to. It shares its rating with `not_attested`, which means that no attestation is in effect, but only the latter is labeled Not attested on the page. The two remaining manual-only statuses, `attested_completed` and `attested_accepted_risk`, are rated `passed` and appear as Passed.

**3. The settings look correct, yet both views say Failed.** A Failed (`control_failed`) attestation in effect turns an automatic control with a passing check, or a manual control, into `failed`, and `attestation` is again `null`.

**Where the hidden attestations are.** A `null` is no evidence that nobody attested. The response never displays Failed attestations, Completed attestations on automatic controls, or attestations on information-only controls. It also returns `null` for an accepted risk while the check passes on the accepted value. The Activity Feed records the omitted kinds too, so we look there.

**Report change.** Entries rated `descriptive` will show their status. The page calls all of them Descriptive, but `descriptive` is an information-only control, `not_applicable` does not apply to us, and `not_evaluated` means that the setting, or one deciding applicability, could not be read.